An MCP App view in Claude can open with its `<iframe>` not showing the website that it was meant to embed. The cause is found by reading the error or log line that appears and tracing it to its source: a message may name `frame-src`, `frame-ancestors`, `X-Frame-Options` or `frameDomains`, and each points to a different problem. These messages appear in the developer console. In a browser, that is the console for the Claude page. Inside a Claude app, the developer tools give access to it.